**`updated_at` on a user profile**

`updated_at` is the time a Claude API user profile (beta `BetaUserProfile`, a record of an entity that a platform serves) was last modified, in RFC 3339 format. It normally also updates shortly after Anthropic gives the profile an approval or withdraws one. Other changes to the statuses that Anthropic reports do not always update it, so the status itself should be read instead of watching this timestamp.

```json
{
  "updated_at": "2026-03-15T10:00:00Z"
}
```